The founder of a three-person travel startup is stuck between two options for her itinerary-planning agent: pay for the most capable model on every step, or use a cheaper model and accept weaker decisions.

Anthropic describes a third option, which it named the advisor strategy in its April 9, 2026 announcement of the advisor tool on the Claude Platform. The strategy pairs two models. Sonnet or Haiku is the executor, the model that carries out the task. Opus is the advisor, the model that gives the executor guidance when needed.

According to Anthropic, this pairing brings near Opus-level intelligence to agents while keeping costs near Sonnet levels, and developers who wanted to balance intelligence and cost had already converged on the pattern. The evaluations published with the announcement used Opus 4.6 as advisor, with Sonnet 4.6 or Haiku 4.5 as executor.